**Running custom tools in parallel**

To let Claude call your custom tools in parallel in a Claude Agent SDK application, first check which of them have no side effects, for example lookups that read data without modifying anything. Only those tools are the ones to mark. The mark is an annotation on the tool definition, written `readOnlyHint: true`.